The `Timeout` option of the Anthropic C# SDK takes a `TimeSpan` and sets a custom request timeout for Claude API calls. It can go on the client at construction, or on a single method call through `WithOptions`, which doesn't affect the original client. Both are shown here with a 42-second limit, where `parameters` is a `MessageCreateParams` instance:

```csharp
using System;
using Anthropic;

// On the client
AnthropicClient client = new() { Timeout = TimeSpan.FromSeconds(42) };

// On a single method call
var message = await client
    .WithOptions(options => options with { Timeout = TimeSpan.FromSeconds(42) })
    .Messages.Create(parameters);
```